When Jonah inherited a DevOps repository, he found a shell script full of raw requests to /v1/organizations/federation_rules. It builds JSON with string concatenation and breaks whenever someone edits it. He wants typed Python in its place.

The Anthropic Python SDK exposes that path as federation rules, a beta resource named `client.beta.organization.federation.rules`. Each request in the old script has a counterpart on his SDK client, `client`:

```python
rules = client.beta.organization.federation.rules
rule = rules.create(**params)                      # POST
rule = rules.retrieve(federation_rule_id)          # GET
rule = rules.update(federation_rule_id, **params)  # POST
page = rules.list(**params)                        # GET
```

Creating and listing go to /v1/organizations/federation_rules, and retrieving and updating go to /v1/organizations/federation_rules/{federation_rule_id}. Jonah should note that an update is a POST. For type hints, `list` yields `SyncPageCursor[BetaFederationRule]`, and the other methods each yield one `BetaFederationRule`.